# Decision guide: which form of `/claude-api managed-agents-onboard` to use

Claude Managed Agents is a hosted service in which Anthropic runs the agent loop and the developer defines the agent. Its onboarding command has three forms, and what follows the subcommand determines where the agent design starts.

| Your starting point | What to type | What happens |
|---|---|---|
| An idea you can describe in words | `/claude-api managed-agents-onboard` | An interview runs, from task description to a live test session |
| A web page to work from | `/claude-api managed-agents-onboard https://...` | The page named by the URL takes the place of the interview |
| A known quickstart template | `/claude-api managed-agents-onboard deep-researcher` | Onboarding proceeds from that Managed Agents template |

**Choose the bare command** when the agent exists only as a goal. The interview asks what the agent should do and what triggers it, then proceeds through four stages: describing the task, configuring the agent, configuring the environment and running a session. The environment is the sandbox that the agent works in, and a session is one run of the agent. Developers who have used the Console quickstart will recognize the order, since both follow the same arc.

**Choose the URL form** when a page should be the basis for onboarding. The URL does not add to the interview questions. It replaces the interview.

**Choose the template form** when you already know a quickstart's name. `deep-researcher` is one such name.

If you are unsure whether a template applies, use the bare command. Once you have described the job, a fitting template is offered a single time.